**Q: With a self-hosted sandbox, the entire Claude Managed Agent moves onto my servers, orchestration and all. Correct?**

That's not how it works. Self-hosted sandboxes in Claude Managed Agents, announced by Anthropic in public beta on May 19, 2026, split the work in two. Tool execution is the part that moves, and it goes to your own configured environment, either on your infrastructure or with a managed sandbox provider. The agent loop stays on Anthropic's infrastructure. That loop is the component responsible for orchestration, context management and error recovery. On your side, you keep sensitive files, packages and services, and you set the resource sizing and the runtime image.